**Q: Macrobond Assist tools for Claude: how many, and what names?**

Macrobond Assist, a plugin in the Claude marketplace that connects Claude to macroeconomic time series, provides 12 tools. Six have names beginning with `fetch_`:

- `fetch_all_vintages`
- `fetch_entities`
- `fetch_nth_release`
- `fetch_observation_history`
- `fetch_series`
- `fetch_vintage_series`

Three names begin with `get_`:

- `get_attribute_information`
- `get_instructions`
- `get_revision_info`

The remaining three each have their own prefix:

- `list_attribute_values`
- `search_entities`
- `suggest_search_phrase`

These are the names as they appear under Tools on the Macrobond Assist listing at claude.com/marketplace/plugins/macrobond-ai-datafeed-mcp, where the plugin can be added to Claude.